# Worked example: following one workspace through the Compliance API feed

A platform administrator wants to trace the history of one workspace using the Claude Compliance API endpoint `GET /v1/compliance/activities`. Three records match its ID. The excerpts below omit `actor` and other fields.

**Creation**

```json
{
  "type": "platform_workspace_created",
  "workspace_id": "wrkspc_01HX...",
  "name": "Search team",
  "display_color": "#ACA1CC",
  "allowed_inference_geos": "global,us",
  "default_inference_geo": "us"
}
```

The `name` and the hex-coded `display_color` are optional descriptive fields. The `allowed_inference_geos` string is a comma-separated list of the inference geos the workspace allows, here `global` and `us`. Had every geo been allowed, the value would read "unrestricted". The `default_inference_geo` value is the geo used when a request does not specify one. No `external_key_id` appears: that field holds the tagged ID of the workspace's customer-managed encryption key and is absent when the workspace has none.

**A setting change**

```json
{
  "type": "platform_workspace_anthropic_human_review_updated",
  "workspace_id": "wrkspc_01HX...",
  "previous_value": false,
  "current_value": true
}
```

This activity records the workspace's Anthropic human review setting being enabled or disabled. The setting was off immediately before the change and on immediately after it, so the change enabled it. Both booleans are optional and may be null.

**Archival**

```json
{
  "type": "platform_workspace_archived",
  "workspace_id": "wrkspc_01HX..."
}
```

The third record shows that the workspace was archived, and its `workspace_id` is the tagged ID of the archived workspace.